# Decision guide: which TRES Finance report answers the question

The tres-report-advisor skill recommends the right TRES report. It belongs to the official TRES Finance plugin for Claude Code (blockchain accounting workflows, ledger management, transaction analysis), and its catalog describes itself as a complete reference to all 18 reports, listing API types, Excel tabs, key columns, primary use cases and related reports.

- **Tax or capital gains:** choose Realized Gains & Losses (`EXTENDED_RAW_TRANSACTIONS`), the catalog's go-to report for both. Its four tabs are Summary Per Asset, Summary Per Year, Summary per Tx Activity and raw_data; Summary Per Year shows annual totals at a glance.
- **An auditor asks "which specific lot was sold":** the catalog calls Cost Breakdown Raw Transactions essential here. It also handles FIFO/LIFO (first-in or last-in, first-out) verification, tax-lot tracing, cross-wallet lot tracking and requests for the full acquisition-to-disposal chain.
- **The individual transactions behind an aggregated entry:** use Rollup Breakdown (`ROLLUP_BREAKDOWN`) for rollup verification, individual staking reward events and audit detail. Its raw_data tab has 46 columns, following the Transaction Ledger's structure plus Rollup Parent TX Hash. It matters only to organizations with rollup/aggregation rules and is empty without configured rollups.
- **A clean summary for a board or outside party:** Asset Balances V2 (`RAW_BALANCES_V2`) presents the Asset Balances data more cleanly. It does not support Time Capsule, the option that reconstructs past balances, so historical questions go to Asset Balances with Time Capsule or to Archives.
- **Most "historical balance" questions:** the default recommendation is Historical Balance Format, which, unlike the commit-based Archives report, needs no commit at the chosen date. It fits month-end close without a prior commit, auditor balance confirmation and ad-hoc lookups.